History teachers ask where things come from, and one of them does so during planning for a staff workshop on AI: "Whose ideas are we teaching here?" The facilitator, an English teacher, wants to credit the right people on her opening slide.

Her session uses the kit from AI Fluency for pK-12 Train the Trainer, a Claude Academy course. That course is based on the AI Fluency Framework, which two professors developed: Prof. Rick Dakan of Ringling College of Art and Design and Prof. Joseph Feller of University College Cork. Those are the names and affiliations for her to cite for the framework. The course itself is copyright 2026 Anthropic and the American Federation of Teachers and is released under the CC BY-NC-SA 4.0 license, details that she can place on the same slide.